Mateo has written his own thin HTTP wrapper to pull listings from the official Model Context Protocol (MCP) Registry into a marketplace page, and he is tired of maintaining it. He wonders whether an official library is anyone's job. Client SDKs are in the scope of the MCP Registry Working Group, defined as generated or hand-maintained client libraries that make it easy for clients and sub-registries to integrate with the registry API. Being in scope did not mean being shipped, however. In the group's charter, last updated 2026-07-30, client SDK generation and publication was at the Ideating stage, with a Q3 2026 target and no champion assigned. Mateo should check the current state before deleting his wrapper, for example in the `#registry-dev` Discord channel.